**Q: Time saved per developer with Claude Code, according to IDC?**

The average was 46.7%. Software engineering teams using Claude Code reported that time saving in the IDC Business Value Solution Brief for Claude Code, a study sponsored by Anthropic, and the figure is averaged across the four U.S. organizations that IDC examined. Converted to hours, it is the equivalent of 18.7 hours of capacity per developer in a 40-hour week. The number is what the teams reported, and IDC's interviews took place in Q1 and early Q2 of 2026. Anthropic published the result on December 3, 2026.